**When a Claude Desktop bootstrap server fits**

A bootstrap server, the self-hosted HTTPS endpoint that returns each user's Claude Desktop configuration as JSON, suits two situations. One is an organization that has no MDM (mobile device management). The other is configuration that varies too widely for per-group profiles, such as per-user gateway credentials, per-team model allowlists, or per-user OpenTelemetry attribution. If one configuration or a few group-scoped profiles cover the fleet, deploying with MDM is simpler, and most MDMs support role-based distribution.